**Before I plan anything, can someone give me the complete model list for customer-facing Enterprise Frontier Safeguards on the Claude API?**

Sixteen models are supported, all through the Messages API and all in beta:

- **Claude Fable:** 5.2, 5.1 and 5
- **Claude Opus:** 5.6, 5.5, 5, 4.8, 4.7, 4.6 and 4.5
- **Claude Sonnet:** 5.6, 5.5, 5 and 4.6
- **Claude Haiku:** 5.5 and 4.5

This list applies to Enterprise Frontier Safeguards (EFS) for customer traffic on the Claude API, where a company serving Claude to its own customers keeps their safety data in a bucket that the company or the customer holds. Don't carry the list over to every platform: Amazon Bedrock (bedrock-runtime), for example, supports only the three Fable models.